`anthropics/anthropic-sdk-python` is the GitHub repository that hosts the source code of the Anthropic Python SDK, the library that gives Python applications access to the Claude API. Its address is https://github.com/anthropics/anthropic-sdk-python. The repository name differs from the package name, which is `anthropic`:

```bash
pip install anthropic
```

The repository also holds the v1 migration guide, which lists the breaking changes for anyone upgrading from a 0.x release.